Claude Security is Anthropic's product that scans codebases for vulnerabilities and suggests patches for human review. Starting August 21, 2026, its scans ran on Claude Mythos 5. At that date the product was in public beta for Claude Enterprise customers. Scans with Mythos 5 are billed as standard token usage under the customer's existing plan, and there is no separate add-on.